**Q: Is there a way to hook Claude up to Things, the task manager?**

Yes. The Claude marketplace lists an extension called Things (AppleScript), which is a Claude Desktop Extension. It integrates Claude Desktop with the Things task manager, and the connection runs through AppleScript automation, which is where the parenthetical in its name comes from.

The listing summarizes it as a "Claude Desktop Extension for Things, the award-winning personal task manager." The "award-winning" label is the listing's own description of Things. Claude Desktop is the Claude product that the listing names for this integration, and the marketplace page offers an "Add to Claude" button.